**200K or 1M behind a proxy**

Opus 4.6 runs with a 200K context window behind an LLM gateway unless you choose its `[1m]` variant, whereas Opus 4.7 and later get 1 million tokens with no suffix. The reason is that Claude Code mirrors the Anthropic API's window size for every model it recognizes, even when requests travel through a gateway or some other proxy. Such routing is set with the `ANTHROPIC_BASE_URL` variable.